`name`, `description` and `metadata` are the descriptive read-only attributes of the `anthropic_beta_environment` data source in the Anthropic Terraform provider (public beta). `name` is a String with the human-readable name for the environment. `description` is a String the user provided, and it is null when unset. `metadata` is a Map of String containing user-provided key-value pairs.

```text
name         (String)
description  (String, null when unset)
metadata     (Map of String)
```